**Sorting a Google Drive file listing**

Eleven sort keys are available when listing files with the Google Drive API v3: `createdTime`, `folder`, `modifiedByMeTime`, `modifiedTime`, `name`, `name_natural`, `quotaBytesUsed`, `recency`, `sharedWithMeTime`, `starred` and `viewedByMeTime`. Several can be chained with commas, and the suffix ` desc` makes a key descending. The value below has three keys, with the middle one descending:

```
folder,modifiedTime desc,name
```

According to the google-drive-api skill in claude-tag-plugins, such a value goes in the `orderBy` parameter.